Deleting a Claude Tag session has three consequences, according to Anthropic's December 4, 2026 announcement for Enterprise organizations. First, any work still running in the session stops. Second, any output that isn't saved yet is lost. Third, the deletion is irreversible, because the session can't be restored once it has been deleted.